A junior developer at an insurance broker wrote a script that checks whether the team's monitoring system is receiving data from its Claude organization. The script prints "OK" every time, even on the day she deliberately broke the receiving end.

Her script looks only at the HTTP status from Test a Telemetry Destination in the beta Claude API:

```
POST /v1/organizations/telemetry_destinations/{destination_id}/test
```

This endpoint sends one test span to a registered OpenTelemetry destination and reports the destination's answer. Its response is 200 whether or not the destination answered with a 2xx status, so a 200 does not show that the test passed. The outcome is in the response's `result`, which has either the type `success` or the type `failure`, with the reason in `error`. The fix is to read the type of `result` and print `error` when the type is `failure`.